**Layout sketch: what belongs in the repo of a Claude app eval**

Picture the repository after an eval has been added to an application that uses the Claude API. Four kinds of content sit in it, each for a stated reason.

**The team's own pieces, intact.** Test cases (even an informal spreadsheet), a grader or scoring function, and a harness that runs the app over inputs all count as existing work. Whatever exists is used, and only missing pieces are built. A grader that is being reused gets a wrapper and no rewrite. Which pieces are reused and which are new is stated before any code is written.

**A thin adapter beside the harness.** The eval report reads one output shape, defined by the report's schema:

```
results.jsonl
traces/
```

Because nothing else is required of a runner, a plain Python script, a CLI or a pytest suite can feed the report once an adapter emits that shape. Replacing a working harness with new scaffolding is unnecessary.

**Inputs, or pointers to them.** If production inputs are too sensitive to store, the repo carries only their identifiers and the runner fetches the real content at eval time, which keeps sensitive data off disk. Another route is for the data's owner to pull a sample and anonymize it personally before it is added.

**Data that will last.** An eval earns its value by being run again after later changes. One that rests on data the team can't keep will not be runnable next quarter, which makes it worse than a synthetic set that stays available.